Activating a newly installed Claude Code plugin usually takes no extra work from the user. Either the install summary reports the plugin as active in the session already, or Claude Code performs the needed reload itself. The exception comes when that reload shows a warning that the user's next message would re-read the entire conversation. To turn the plugin on despite the warning, the user adds the `--force` flag to the reload command and runs `/reload-plugins --force`.